A stem cell researcher has an older dataset in which only chromatin accessibility was measured. She would like an estimate of gene expression for those cells, and her collaborator has the opposite gap: expression without accessibility.

MultiVI, a deep generative model for RNA-seq and ATAC-seq data, supports imputation of a missing modality. The MultiVI reference in the scvi-tools skill of Anthropic's bio-research plugin shows one call for each direction on a trained `model`:

```python
imputed_rna = model.get_normalized_expression(
    modality="rna"
)

imputed_atac = model.get_accessibility_estimates()
```

The first call, `get_normalized_expression` with `modality="rna"`, imputes RNA expression for ATAC-only cells, and the reference notes that it is useful when integrating with ATAC-only datasets such as hers. The second call, `get_accessibility_estimates`, imputes accessibility for RNA-only cells, which fills her collaborator's gap.